**If I can skip unknown fields in Inference hooks, can I just skip whole frames I don't understand too?**

A whole frame can't be skipped, because the request is still waiting on a verdict. When the top-level `type` is new to your AI security server, respond with HTTP 200 and:

```json
{
  "action": "allow"
}
```

An error status would be a webhook failure, and sustained failures trip the circuit breaker that stops enforcement for your Claude Enterprise organization.

This fallback has a side effect. A server with no rules for the file frame treats it as unknown and allows every file. Add those rules before an Owner turns on **Check files**.